`--json` works on more Claude Code plugin commands than `claude plugin install`. On `claude plugin uninstall`, `claude plugin update`, `claude plugin enable` and `claude plugin disable`, it prints the same result object (`command`, `outcome` and `message` on the last line of stdout), along with fields that belong to that subcommand. Usage errors are the exception: an invalid `--scope` value, for example, produces no result line at all. The command exits `1` and writes the reason to stderr.